**Searching the repo for the output cap finds nothing**

A contractor auditing a PHP storefront's product-description writer searches for `max_tokens` and gets zero hits. He needs to confirm that the cap never shifts while a long description is continued.

The setting has a different spelling in several Claude SDKs:

| SDK | Name |
|---|---|
| PHP | `maxTokens` |
| Java | `.maxTokens()` |
| C# and Go | `MaxTokens` |

The audit matters because the store uses prompt caching together with Resumable Messages, the beta feature for continuing a paused turn with a resumption token, on Claude Models on Google Cloud (Google managed). In that setup, the Python, Go, Java, and PHP SDKs keep the value fixed for the whole turn instead of ordering request fields. He should search for `maxTokens` and verify that the first request and each resuming request pass the same number.